**What has to be switched on for a Claude Managed Agents job to look up today's prices online?**

Two layers need attention: the agent and its environment. On the agent, set `web_search` and `web_fetch` to `enabled: true` in the built-in `agent_toolset_20260401` toolset. In the Python SDK, the `tools` entry reads:

```python
{
    "type": "agent_toolset_20260401",
    "default_config": {"permission_policy": {"type": "auto"}},
    "configs": [
        {"name": "web_fetch", "enabled": True},
        {"name": "web_search", "enabled": True},
    ],
}
```

Then check the environment's networking mode. Under `limited` networking, those two tools reach only the hosts named in `allowed_hosts`. When no hosts are listed, they return no page and no search result, even though they are enabled. List the sites the job reads, and remember that each listed host also becomes reachable from the sandbox.